Before launch, an engineering manager named Olu wants to know how many rounds of work his team's coding assistant will take for each request. He has been hoping for a single number to put in his planning sheet.

With the Claude Agent SDK (TypeScript or Python), the count depends on the task. The unit is the turn, one pass through the agent loop. A quick question such as "what files are here?" might take two or three turns: one or two calling the `Glob` tool, then one responding with the results. A complex task such as "refactor the auth module and update the tests" can chain dozens of tool calls across many turns, as Claude adjusts after each result. Olu should plan separately for quick questions and large tasks, and he can cap the loop with `max_turns` / `maxTurns`.